A copywriter at an agency made her own style-checking add-on and passed it around. She is about to move to another team, and her manager asks the workspace administrator who has been given access to it.

Because the Plugin is owned by a member, the relevant records are its shares. The Claude API's List Plugin Shares endpoint returns them:

```
GET /v1/organizations/plugins/{plugin_id}/shares
```

It lists the shares that the owner of a member-owned Plugin has given, most recently granted first. A share can go to one of three audiences: every member of the organization, an RBAC Group, or one member. From the list, the administrator can tell whether the copywriter opened her Plugin to the whole agency, to a group such as the editorial team, or to individual colleagues, with her latest shares shown at the top.